# Worked example: a scheduled API key audit with the Admin API

A platform team wants a recurring report of stale Claude API keys. The Admin API suits this job, since it can list, rename, deactivate and archive keys. It has no way to create them. Any replacement key has to be made in the Claude Console.

The script uses the Anthropic Python SDK (1.1.0 or later, Python 3.11+). `client` is authenticated as an organization admin, because a key scoped to a single workspace can't call the Admin API.

```python
from datetime import UTC, datetime

MAX_KEY_AGE_DAYS = 90
now = datetime.now(UTC)
workspace_names = {w.id: w.name for w in client.beta.organization.workspaces.list(limit=1000)}

flagged = []
for key in client.beta.organization.api_keys.list(status="active", limit=1000):
    if key.scope.type == "workspace":
        where = workspace_names.get(key.scope.workspace_id, "Default")
    else:
        where = "(organization)"
    old = (now - key.created_at).days > MAX_KEY_AGE_DAYS
    if old or key.expires_at is None:
        flagged.append(key)
        print(key.name, where, key.partial_key_hint or "-")
```

Two rules apply. The first compares `created_at` with a threshold, set here to the 90 days used in the Claude Cookbook example. The second catches keys whose `expires_at` is `None`, meaning that they never expire.

The `"Default"` fallback is deliberate. `workspaces.list()` omits the organization's default workspace, so a `workspace_id` with no entry in the dictionary belongs to it.

This script only prints, which makes it a dry run. Someone should read the output before any key is turned off. Suppose a key named `backend-prod` has no expiry date: the second rule flags it even though production traffic depends on it, and once deactivated it begins failing requests immediately.